**An archived session may still be running on your computer**

Archiving a session does not guarantee that it stops, since it may keep running on your computer. Claude Code 2.1.334 (December 1, 2026) put that warning into a question that appears before the archive goes ahead. The prompt is shown when the session is both working and connected and the archive is chosen from the session's menu in Remote Control.